**Q: My coworker says 401 and 403 from Claude's Compliance API are basically the same problem: bad key, go rotate it. True?**

No, they describe different failures. A 401 Unauthorized on a key request means that the Compliance Access Key (`sk-ant-api01-...`) or Admin API key (`sk-ant-admin01-...`) failed to authenticate, because it is invalid, deactivated or expired. Those errors have the `error.type` `authentication_error`.

A scope-related 403 Forbidden means that the key in `x-api-key` did authenticate, but it carries none of the scopes (permissions) that the endpoint accepts. Those errors have the type `permission_error`.

A new key with the same scopes would therefore fail with the same 403. That case needs a key that carries the missing scope, or the right key type. Retrying unchanged fixes neither status.